The place where a developer normally types to his warehouse-slotting agent has turned into a question. The agent wants to move pallets to an aisle that is closed for repairs, and he would like to refuse and explain.

He is in the terminal view of `ant beta:sessions connect` (`ant` CLI 1.32.0 or later), attached to a Claude Managed Agents session. The input line changes to **Allow tool call?** when a tool call is waiting for approval. That happens under an `always_ask` policy, or under `auto` when the server reaches no determination.

Three answers are offered: **Yes**, **No**, and **No, and tell the agent why**. He picks the third and types "Aisle 12 is closed this week." The CLI sends his choice as a `user.tool_confirmation` event, and the reason he typed travels as that event's `deny_message`.